**`ApplyTemplatetoCommonAreas` and `UpdateCommonAreaPinCode`**

`ApplyTemplatetoCommonAreas` is the Zoom Phone API operation that applies a template to common areas. It is a POST, and the template is identified by `{templateId}` in the path after the segment `template_id`. `UpdateCommonAreaPinCode` is a PATCH that updates the PIN code of the common area named by `{commonAreaId}`. Both appear under Common Areas in the Phone reference of the Zoom plugin in Anthropic's knowledge-work-plugins repository.

```
POST  /phone/common_areas/template_id/{templateId}
PATCH /phone/common_areas/{commonAreaId}/pin_code
```